Suppose you deployed a Claude Enterprise MCP tunnel with Argo CD, or with `kubectl apply` and Kustomize, and a check has no instructions for your tool. Follow the Helm version, which assumes `values.yaml` and the name `mcp-tunnel`. If you gave your install a different name, put that name wherever `mcp-tunnel` appears in steps and commands. A Docker Compose install follows its own convention: work from the install's deployment directory. An individual step can override any of these defaults.